**I assume I have to write the query myself and tell Claude which tables to use when I work with Millentic. Is that right?**

No. With the Millentic connector for Claude, you ask your question in plain language and get an answer from live data. According to the Millentic listing in the Claude marketplace, Claude does four things in turn: it finds the right tables, builds the query, checks it, and shows the result. That result appears directly in the conversation, in the form of a table, a pivot or a chart. Choosing tables and composing the query are therefore steps that Millentic's listing assigns to Claude.